**Claude doesn't pause while an async approval runs**

Because Claude carries on working during an async tool call on the Claude API, a payment tool can be called while the payment's approval is still outstanding. Deploys and refunds face the same ordering problem whenever they depend on an earlier check. Trusting Claude to interpret a tool result and wait is not a dependable barrier. The main safeguard is the application's own code, which should enforce the approval or check itself before carrying out the risky step.